**Why is `recommended_model` only sometimes filled in on refusals?**

Most of my refused beta Messages API responses have `recommended_model: null`, but now and then there's a model name. What's the pattern, and what do I do with the name?

**Answer:** The field `stop_details.recommended_model` is the server's suggested retry target for a refusal. It is populated when a fallback attempt could not be made, which happens when the fallback model's rate limit was exhausted or when that model was overloaded. The value names the fallback model, and you can retry your request against it directly. In every other case the field is null, which explains most of what you are seeing. Your handler can test for a non-null string and use it as the target of the retry.